**Connecting to Zoom whiteboards over MCP**

For whiteboard work over the Model Context Protocol (MCP), Zoom hosts endpoints under the `/mcp/whiteboard/` path. A client should prefer Streamable HTTP, the recommended transport, at `https://mcp-us.zoom.us/mcp/whiteboard/streamable`. SSE remains available as the fallback at `https://mcp-us.zoom.us/mcp/whiteboard/sse`. The server behind these addresses is Zoom's Whiteboard MCP, and the Zoom plugin for Claude, a partner-built plugin in anthropics/knowledge-work-plugins, documents it in a whiteboard skill of its own.